A systems administrator notices that the account running the policy services could also edit the list of trusted signers, and so could approve its own limits. The openshell-policy quickstart in anthropics/claude-quickstarts treats this as protecting the trust root, and gives three steps:

1. The policy owner owns `policy/`, `agentpolicy.yaml` and the directories above them.
2. The services run as an account of their own that can write only `state/`.
3. `protect_signers: true` is set.

With that setting, the services refuse to run if their account could edit or replace `signers.yaml`, the file that lists the keys that may sign ceilings (each agent's maximum network access).

Some `agentpolicy` commands then belong to a person who can write `policy/`, rather than to the service account: `promote` and `shrink` with `--apply`, `check`, and `ceiling`.